**Q: I always start tmux with `-CC` in iTerm2. Should a Claude Code mod's image draw in that setup?**

No. When tmux runs inside iTerm2, a mod's `Image` element draws as a picture only if tmux runs without `-CC`. Two more conditions apply in that combination: fullscreen rendering must be on, which you get by running `/tui fullscreen` at the Claude Code prompt, and the environment variable `CLAUDE_CODE_ALT_SCREEN_FULL_REPAINT` must be unset. If any of the three fails, you see the dimmed `alt` text.

The tmux window also can't be bigger than the iTerm2 window, and the general tmux requirements still hold, including iTerm2 3.5 or later, tmux 3.3 or later, and Claude Code v2.1.310 or later.